**Q: My Node app's logs show errors from Claude's fallback middleware on streamed refusals, and I never wrote a logger for that. Can I route them to my own handler?**

A: Those lines come from the default behavior of `onError`, an option of the TypeScript SDK's `betaRefusalFallbackMiddleware()` (client-side refusal fallback, beta). Left unset, it logs the error. Supply your own `onError` to handle these cases yourself.

It's called when a streamed refusal reaches your code, and `kind` holds one of three values:

- `no_credit_token`
- `chain_exhausted`
- `request_failed`

Branch on `kind` if you want separate handling or counters for each. The option is specific to TypeScript among the Claude SDKs. For the rest of the setup in this language, create the state with `new BetaFallbackState()` and pass it as the `fallbackState` request option.